**Q: Our deploy script left the version variable blank, so the Claude Compliance API got an empty `anthropic-version`. I assumed it would fall back to a default. Doesn't it?**

No. An empty `anthropic-version` value makes every Compliance API endpoint return a 400 `invalid_request_error`. A value that isn't an available API version, such as a mistyped date, gets the same 400 on every endpoint. The fallback you have in mind applies only when the header is missing altogether, and then only on some endpoints. A header that is present but blank always fails. Fix the variable so that the request carries an available version, for example `anthropic-version: 2026-10-21`.